**Formatting in chat with Claude Fable 5.1**

Claude Fable 5.1 uses bold less than earlier models and is less likely to reach for headers, lists, or quotation marks. Earlier models overused bullets and bold in chat, so many prompts contain anti-formatting rules. Remove that language for Claude Fable 5.1, or replace it with a rule stating when formatting is appropriate:

```text
Use lists and bullet points when asked to, or when the content is multifaceted enough that they help with clarity. If the person explicitly requests minimal formatting, always format your responses without bullet points, headers, lists, or bold emphasis, as requested. In conversational, personal, or emotional exchanges, keep to plain prose.
```